Making a skill or plugin available to @Claude everywhere does not require editing each Slack workspace or channel overlay (the child agent scopes), because those pick it up automatically from above. The `config-guide` skill in Anthropic's claude-tag-troubleshoot plugin gives two places to put it so that this happens: an identity profile bound at org scope, or the organization's one org-level agent.